**I'm calling `/v1/dreams/...` on the Claude API to look up a dream. Do I put my memory store's ID in the URL, since that's what the dream works on?**

No. The path takes the ID of the dream itself. In `GET /v1/dreams/{dream_id}`, the `dream_id` parameter is a string, and dream IDs have the form `drm_...`. A dream is the asynchronous job that reads a memory store and past sessions and writes a reorganized version of the store, and it has its own identifier. The memory store IDs show up inside the returned `BetaDream` object, as `memory_store_id` values in the `inputs` and `outputs` arrays. The Dreams API is in research preview, which means these shapes can change without the deprecation period of stable endpoints.